A coding bootcamp creates an agent environment for each cohort, then archives and deletes it when the course ends. Its admin page copies whichever notification came last, and several deleted environments now show as merely archived.

Claude Managed Agents webhooks carry no ordering guarantee. A `.deleted` event can arrive before the `.archived` event for the same resource, so `environment.deleted` may be followed by a late `environment.archived`. Sessions behave the same way: `session.status_idled` may arrive before `session.outcome_evaluation_ended`. Arrival order says nothing reliable about what happened first.

The handler should treat each delivery as a prompt to fetch the resource and set application state from what comes back. Deletion needs special handling, because no object is left to fetch and the `environment.deleted` event itself is final. Once the admin page has recorded a deletion, a later `environment.archived` should not overwrite it.